Every Friday a product manager assembles a status report in the order her team expects. Claude handles each step well when asked, yet she has to restate the order every time. In Anthropic's March 2026 account of Agent Skills, what she needs is an encoded preference skill, the second of two general categories. Such a skill documents a workflow where Claude can already do each piece, and it sequences those pieces according to the team's process. Anthropic gives two examples: a skill that walks through NDA review against set criteria, and a skill that drafts weekly updates with data from various MCPs. The first category, capability uplift skills, differs in helping Claude do something the base model can't do or can't do consistently.